**Limiting accepted tokens to your own environment**

To turn away session tokens issued to another organization, a service has to look for its own `ccpool_...` environment ID, the value also found in `ccr:pool_id`. Matching `anthropic-api` won't do it, because every Claude Code session token lists that string. In self-hosted environments (Team and Enterprise plans, public beta) both values sit in one array of strings, the token's `aud` claim.